**Briefing: what is assumed in the tax-season-organizer estimated tax summary**

An accountant who receives a quarterly estimated tax summary from the tax-season-organizer skill, part of Anthropic's Small Business plugin, can find its assumptions in several fixed places.

The header comes first. It is an H2 that reads "Estimated tax summary" and gives the quarter and the tax year. The subline below it states the prepared date, the year the rate tables came from, and "For review by your accountant." The not-tax-advice line belongs in the header too.

The business type is unconfirmed. In the year-to-date (YTD) snapshot, the skill instructs Claude to flag the type, such as sole proprietor or S-corp, as assumed. The same snapshot shows YTD net profit with its date range and an estimated annual net profit annualized from it.

The bracket is a default. The federal income tax estimate uses an assumed bracket of 22% by default and carries a note to confirm it with the accountant. It is shown with adjusted net income and the federal estimate. That estimate, added to self-employment (SE) tax, makes up the total estimated annual liability.

The final section bullets every assumption:

- the bracket rate
- the business structure
- state taxes excluded
- the deductible SE half included
- deductions not applied: home office, QBI (qualified business income) and depreciation

Just before that list sits the safe harbor note. It reminds the owner to ensure that total payments meet 100% of prior-year tax, or 110% if AGI (adjusted gross income) exceeded USD 150k.